**Briefing: Claude Sheets reaches general availability**

Anthropic announced in the Claude changelog that Claude Sheets had become generally available and was rolling out on all plans, including the Free plan. The entry appears under the Artifacts feature of Claude.

**What it is.** Claude Sheets is a way to get a working spreadsheet out of a conversation. In any chat, a user asks Claude for a tracker, a budget or a financial model, and Claude builds a sheet with tabs and formulas. The user, their team and Claude can all keep editing that sheet together afterward.

**What came with the release.** The announcement named four newly usable features:

- connected sheets
- dynamic sheets
- custom visuals
- walkthroughs

**What Enterprise organizations should note.** The announcement set a default for Enterprise plans. Anthropic said that Claude Sheets would turn on by default on January 6 for eligible organizations that had not chosen a setting. Two conditions therefore limit the change: the organization has to be eligible, and it must not already have picked a setting for Claude Sheets. The Help Center lists which organizations can use the product.